**When our provider is overloaded, does Claude Desktop fail over to another model for everything, Code sessions included?**

Not for everything. In Claude Desktop on third-party (3P) 20.10192.0 or later, the switch is triggered when the provider reports that the model is overloaded, returns a server error, or says that the model doesn't exist or isn't allowed. These kinds of work then continue on another model from your configured list, without asking the user:

- A run of a scheduled task
- A project chat
- The other chats and tasks of a project that has a project chat

In all other chats and tasks, and in Code sessions, the model stays the same.